A nurse who sits on a hospital's community outreach committee has never written a database query and worries that exploring global health statistics means learning a syntax. With the IHME GBD connector for Claude, that is not needed. The connector gives access to the Global Burden of Disease (GBD) study of the Institute for Health Metrics and Evaluation, and its listing says to ask naturally, with "no special commands required." The work proceeds by follow-up: a user can narrow, broaden or challenge the results in later messages. The nurse might begin by asking about leading causes of death in her country, narrow the question to one cause, broaden it to the surrounding region, and then challenge a result that surprises her, all in ordinary sentences.